`input_examples` is a field of the Claude API tool definitions in the Claude Cookbook's Programmatic Tool Calling (PTC) tutorial of November 24, 2025. It holds a list of sample input objects that match the tool's `input_schema`. For `get_expenses`, which requires `employee_id` and `quarter`, the Python definition includes entries such as:

```python
"input_examples": [
    {"employee_id": "ENG001", "quarter": "Q3"},
    {"employee_id": "SAL002", "quarter": "Q1"},
]
```

The tutorial's baseline agent sends these definitions through `client.beta.messages.create` with `betas=["advanced-tool-use-2025-11-20"]`.